"Says who?" is the usual reaction to advice from an online education company's architecture bot. Its recommendations arrive as bare opinions, and engineers want each one tied to a company standard or a recognized industry practice.

Anthropic's AcmeBot example, a role prompt that makes Claude an enterprise chatbot, anchors answers in standards with a rule plus a sample reply, both in the user turn. The rule for interaction reads:

```text
    - Always reference AcmeTechCo standards or industry best practices
```

A scenario guideline, meaning a situation paired with its expected response, then covers questions about best practices:

```text
    - If questioned on best practices: "Per ISO/IEC 25010, we prioritize..."
```

The sample reply names a standard first and moves on to the priority that follows from it. For the Claude Platform prompt, the developer replaces AcmeTechCo with the company's name and writes a sample citing a standard that its engineers use.